# Decision guide: which sessions can Claude Code message in your setup?

Cross-session messaging lets Claude send text from one Claude Code session to another. What you can reach depends on your operating system, your Claude Code version and how you authenticate.

**Start with the platform.** The feature is available on macOS, Windows and Linux, and Linux inside WSL 2 counts.

| Setup | Minimum Claude Code version |
|---|---|
| macOS, Linux, WSL 2 | v2.1.224 |
| Native Windows | v2.1.234 |
| Same-machine messaging on Amazon Bedrock, Claude Platform on AWS, Google Cloud's Agent Platform or Microsoft Foundry | v2.1.248 |
| Same-machine messaging with feature-flag fetching off | v2.1.248 |

**If both sessions run on one machine,** your provider is no obstacle. Same-machine messaging works on every provider, including the four in the table, and in sessions that run with feature-flag fetching off. Claude Code moves these messages over a per-session socket on the machine itself and never routes them through Anthropic servers. To keep a session from receiving them, set `crossSessionInbound` to `refuse`.

**If the target is a cloud session or a session on another machine,** the session you send from must be connected to Remote Control. That connection needs a claude.ai sign-in as the session's active authentication, along with the other Remote Control requirements. Claude can't find those sessions when you use an API key, and it can't find them on Amazon Bedrock, Claude Platform on AWS, Google Cloud's Agent Platform or Microsoft Foundry.

For example, a developer on Amazon Bedrock with v2.1.248 can have Claude message a second terminal session on the same laptop, but Claude won't find that developer's session on another computer.